`events.stream` comes before `events.send` in a Claude Managed Agents (beta) turn written with the TypeScript SDK. The stream carries only events that occur after it opens, so it needs to be live at the time the `user.message` goes out.

```typescript
const stream = await client.beta.sessions.events.stream(session.id);
await client.beta.sessions.events.send(session.id, {
  events: [{ type: "user.message", content: [{ type: "text", text: "Review the auth module" }] }],
});
```

Swapping the two calls risks missing whatever the session emits between the send and the opening of the stream.